### Counting refusals in a funnel report

**Asked by a product engineer:** For analytics on our Claude linked billing flow, I log every `the user declined the request` as a customer refusal. The number looks high. Is the metric sound?

**Answer:** It mixes several situations. In Claude Platform OAuth linked billing (beta), an `access_denied` redirect carries that same `error_description` when the person clicked **Cancel**, when the approval page had no organization to offer, when your **Who can link** setting blocks linking, and when the app isn't live and the person isn't a test user. The text can't separate them.

Label these events "linking didn't complete," and tell the person the same thing. Ask them to check which Claude account they signed in with and their role in the organization they want to link.